Some MCP connectors in Anthropic's directory have their tools tested one by one by a reviewer, who measures each tool against the connector pre-submission checklist. That happens when Anthropic escalates the listing beyond the default path, in which a remote MCP server submission gets an automatic policy compliance scan and Community approval. The tool-by-tool testing is called Verified review.